Each half of a Claude Managed Agents reconnect passes over its own kind of entry. In the history from `events.list()`, the ones to leave alone are events still waiting in the queue, since the live stream delivers them after processing. On the live stream, the ones to leave alone are live previews. A missing field identifies each kind: queued history events lack a `processed_at` value, and previews lack an `id`.

```ts
// TypeScript, history loop
if (!event.processed_at) continue // still queued

// TypeScript, live loop
if (!('id' in event)) continue // live preview
```